**Q: I've set up a few MCP servers before, so let me check my understanding of Quinbook. The write tools fire straight away, and the "ask first" step comes from the skills rather than the tools. Right?**

Right. The Quinbook plugin's listing in the Claude marketplace says its write tools, which cover the cart, the order lifecycle and contacts in the quinbook ticketing system, execute immediately. The confirmation step it describes belongs to the skills bundled with the plugin, which require confirming with the user first. In practice, a change to a cart, an order or a contact takes effect once the tool is called, so the bundled skills' confirmation comes before the call.